**`userMeetingChain`**

`userMeetingChain` is the example operation chain in the Zoom plugin's authorization-patterns reference. Each operation is an object with `name`, `requiredScopes` and an async `execute(token, previousResults)`. `createUser` runs first, and `createMeeting` then finds the new user's ID through the `createUser` entry in `previousResults`.

```javascript
const userMeetingChain = [
  {
    name: 'createUser',
    requiredScopes: ['user:write:admin'],
    execute: async (token, previousResults) => {
      return await createUser({
        email: 'new@example.com',
        firstName: 'New',
        lastName: 'User'
      }, token);
    }
  },
  {
    name: 'createMeeting',
    requiredScopes: ['meeting:write:admin'],
    execute: async (token, previousResults) => {
      const user = previousResults.find(r => r.name === 'createUser').data;
      return await createMeeting(user.id, {
        topic: 'Onboarding Meeting'
      }, token);
    }
  }
];
```